In a ski resort's trail-report app, short lift updates come from Claude Sonnet 5.5 and the longer morning report comes from Claude Opus 5.5. A developer adding reference links to the team handbook pasted the Opus address, swapped "opus" for "sonnet", and ended up with a URL that differs from the one Anthropic lists.

The two models have separate system cards (Anthropic's detailed documentation for a Claude model), and their addresses differ by more than the model name:

- Claude Opus 5.5 System Card: https://www.anthropic.com/claude-opus-5-5-system-card
- Claude Sonnet 5.5 System Card: https://www.anthropic.com/document/claude-sonnet-5-5-system-card

The Claude Sonnet 5.5 link has a `/document/` segment between the domain and the name. The Claude Opus 5.5 link goes straight from the domain to the name. The handbook needs both URLs exactly as written, one for each model.